Putting a TLS terminator in front of Claude Code's self-hosted Agent Proxy changes which certificates you work with. Two things stay the same: the certificate names the host that runners connect to, and the interception CA that signs per-host certificates for sessions is left as it was. A publicly trusted terminator CA also means no addition to the runners' system CA bundle for it. What changes is the pair of files: the terminator's certificate and its signing CA take the place of `tls.crt` and `serving-ca.crt` wherever a step checks or installs them.